**Q: Quick check: the sample lint command reaches its shell script through a variable instead of a hard-coded path, correct?**

Correct. In the standard plugin example of the `plugin-structure` skill, part of the `plugin-dev` plugin in `anthropics/claude-plugins-official`, the `code-quality` plugin bundles `run-linter.sh` in its top-level `scripts/` directory. The file `commands/lint.md` runs it with this line:

```bash
bash ${CLAUDE_PLUGIN_ROOT}/scripts/run-linter.sh
```

The variable is `${CLAUDE_PLUGIN_ROOT}`, which the skill's README lists under portable path references for Claude Code plugins. The rest of the path, `/scripts/run-linter.sh`, matches the script's place in the plugin's directory tree.